Hannah writes the onboarding guide for new hires at a publishing house and needs two answers: what staff cannot ask their Claude admins for, and who is allowed to reach Anthropic when something breaks. An administrator can pull both from the Claude Compliance API with `GET /v1/compliance/organizations/{organization_id}/settings`.

The string list `disabled_admin_request_types` names the kinds of request that members cannot send to their admins. If `enable_connector` appears there, members cannot submit that request, so the guide should not tell them to.

A second string list, `support_contact_designated_groups`, contains the IDs of the groups whose members can contact Anthropic's support team. It corresponds to the admin setting "Message the Anthropic team". Since the values are group IDs, Hannah needs to match them to groups before publishing.